`closeSession`/`destroy` should be called on teardown of the Zoom UI Toolkit, says the UI Toolkit runbook in the partner-built Zoom plugin for Claude (anthropics/knowledge-work-plugins). The stated purpose of the call is to avoid stale UI state. The same step of the runbook, which covers CSS and lifecycle together, also tells developers to ensure that the toolkit CSS is loaded.